Someone who wants a conversation with Claude to end in a 3D model for SketchUp can find a tool for that in the Claude marketplace. Its stated purpose is to create such models and to iterate on them, starting from what the user says in the chat. The listing appears under the name Trimble SketchUp, and the product is the SketchUp connector for Claude.